**The two forms of a fallback credit retry**

A fallback credit retry (Claude beta `fallback-credit-2026-07-01`) sends a refusal's token to a fallback model in one of two forms. The first resends the original request body with the token. The second appends the assistant content from the refusal, which continues the partial response. When server tools ran before the refusal, only the second form is accepted, and the first returns:

```text
fallback_credit_token: this token must be redeemed by continuing the partial response (append the assistant content from the refusal)
```